**PreToolUse hook input in Claude Code**

`PreToolUse` is the Claude Code hook event that runs after Claude creates tool parameters and before the tool call is processed. Besides the common input fields, its JSON input has three fields of its own: `tool_name`, `tool_input`, and `tool_use_id`. What appears inside `tool_input` depends on the tool being called. A `Bash` call supplies `command`, while a `Write` call supplies `file_path` and `content`:

```json
{
  "hook_event_name": "PreToolUse",
  "tool_name": "Write",
  "tool_input": {
    "file_path": "/path/to/file.txt",
    "content": "file content"
  },
  ...
}
```